Microsoft Graph admin consent is required when Claude for Outlook is deployed through the `claude-for-msft-365-install` setup. To grant it, a Global Admin opens one URL and clicks Accept. The setup wizard places this step before manifest generation so that Claude can ask which app the organization is using. With Anthropic's app, no `graph_client_id` is needed. With the organization's own Entra app, Claude captures that app's `graph_client_id`.